During rehearsal for a virtual museum tour built in Unreal, Priyanka presses the button that should start the guide's Zoom meeting, and the result is not what she expected. She needs to know where to look first.

The Zoom plugin in Anthropic's knowledge-work-plugins repository addresses this in its "Unreal Common Issues" guide for the Zoom Meeting SDK, under "Join/start behavior not matching expectations." It gives two checks.

One is to compare the wrapper docs, which describe the Unreal layer that her project calls, with the base SDK semantics, meaning how the underlying Meeting SDK defines the behavior. The other is to verify "token/signature validity and role alignment." Priyanka therefore reads both descriptions of joining and starting side by side, confirms that her token or signature is valid, and checks that the role lines up with what she is attempting.